**Q: Downloaded a workbook Claude built. Do I have to keep jumping back to the chat to extend it?**

No. Open the file in Excel and carry on with Claude in Excel, which runs in a sidebar inside Excel. From that sidebar, Claude can read your data, change formulas and build on the existing workbook while you stay in the spreadsheet. That makes it a good fit for continuing an analysis that Claude started. With a signal audit workbook for a hiring pipeline, for instance, you could ask it to add a tab checking whether any interview signals are redundant, meaning they measure the same thing as another signal you already screen for.